**Check your organization's limits before covering a refused request**

Many apps using Claude Platform OAuth linked billing (beta) can keep serving a refused customer by resending the request at their own cost. An app whose organization Anthropic has limited to billing customers cannot. Its only route is a request that the customer pays for, made with the customer's access token or with `bill_to: "user_profile"` in `billing_policy`. The Claude API signals the restriction with `403 linked_billing_required`, and the setting that won't help is `bill_to: "self"`.